The person who runs IT for a chain of climbing gyms enters the details of an Azure Key Vault key on claude.ai, clicks **Add**, and gets one short line back:

```text
The encryption key couldn’t be added.
```

This message means that the check on the customer-managed encryption key (CMEK) failed. **Add** on claude.ai runs the same check as **Verify** in the Claude Console and the Admin API's validate call, so the cause is among the verification failure causes for the key's provider: AWS KMS, Google Cloud KMS, or Azure Key Vault.

For this Azure key, the candidates are a wrong organization tag, an unsupported key type or an AES key shorter than 256 bits, a role assignment not yet in effect (a new one can take a few minutes), and vault network rules that block Anthropic.